Each landing-page mockup a bakery owner got from Claude looked like a template she had seen elsewhere. She asked it to "avoid a generic look," and the next version simply looked generic in a different way. Anthropic describes this pattern in its guidance for design work with Claude Opus 5.5: a general instruction like "avoid a generic look" tends to swap one default style for another. What works better, according to Anthropic, is naming the specific patterns to avoid. Its examples are a cream background and pill-shaped buttons. So the owner should look at the mockups she dislikes, pick out the exact elements that bother her, and list them in the request, for instance telling Opus 5.5 not to use a cream background or pill-shaped buttons.